**Q: I'd love to show the advisor model's suggestions in our debugging panel. How do I get the text out when Claude Sonnet 5.6 is the main model?**

There's no way for your application to read it. When Claude Sonnet 5.6 uses the advisor tool, which is in beta on the Claude API, the advice is returned inside an `advisor_redacted_result` block, and its content is encrypted.

Your debugging panel therefore can't print the advisor's wording, and any code that parses, logs or displays the advice text needs to change when you move to Claude Sonnet 5.6. During that move, also verify that your advisor is a model Claude Sonnet 5.6 accepts, such as Claude Opus 5.6, because an unsupported advisor returns a 400 error.